Freedom Forever's permit email agent, built on Claude Agent SDK, fully processed about 71% of emails without human intervention, the solar installer reported in Anthropic's case study. Cases that still needed a handoff to a person had the human work dramatically reduced. Each execution cost $0.20–$0.35 and completed in about two minutes, which the case study puts at two to five times less than the human equivalent.